**An allowlist URL entry with a variable that has no effect**

When a URL entry containing a `${VAR}` reference seems to do nothing in Claude Code v2.1.219 or later, check whether the expansion alters the URL's scheme, host, or path scope. Claude Code disregards an allowlist entry in that situation. Also check where the variable is defined, since the values come only from Claude Code's startup environment plus any `env` values in managed settings. These are the expansion rules for `allowedMcpServers`, the setting that lists which MCP servers may load.